Git for Windows, which provides Git Bash, stopped being a requirement for running Claude Code on Windows in version 2.1.120. Claude Code is Anthropic's agentic coding tool for the terminal, and it runs commands through a shell tool. From 2.1.120 on, when Git Bash is absent from the machine, Claude Code uses PowerShell as that shell tool.